Owen opens a drift table for a client with no allocation structure on file and wonders where the row names came from and why several cells hold words instead of numbers.

The portfolio-rebalance-review skill of Anthropic's Claude for Financial Advisors plugin takes sleeve (asset-class) names, targets and bands from the IPS (investment policy statement) or model. Only when neither structure is on file does it fall back to a template with eight rows: US Large Cap Equity, US Small/Mid Cap, International Developed, Emerging Markets, Investment Grade Bonds, High Yield / Credit, Alternatives and Cash. Its columns are Target %, Current %, Drift and $ Over/Under.

Cells are never blank or guessed. A missing target or band reads "— pending target from advisor". Drift and $ Over/Under are computed only where both target and current weight are in hand; otherwise they read "— pending [what's missing]".